**Q: Claude has six plans, correct? And is the price I see the final amount?**

Six is correct. Anthropic's claude.com homepage names the Claude pricing plans as Free, Pro, Max, Ultra, Team, and Enterprise. On the second point, the displayed price is not necessarily what you will pay, because the prices shown don't include applicable tax. Any tax that applies to your purchase comes on top of the listed figure. A further condition covers the whole lineup: Anthropic states that both prices and plans are subject to change at its discretion, so the set of six plans and what each one costs may be different later.